**Zoho Books: reads without report endpoints**

Zoho Books offers document-level reads and has no profit and loss (P&L), cash-flow or aging report endpoints, according to the report-builder skill in Anthropic's Small Business plugin. Claude assembles the metrics from lists, and the report says so. "Net income" here is invoiced revenue minus recorded expenses and is labelled that way, while a true P&L comes from the Reports export. Payroll expense is not available, so it is taken from the payroll connector (`month-end-prep` Step 5a) or from an export.